Getting every customer success manager (CSM) and account executive (AE) to audit renewals the same way in Claude Cowork comes down to capturing the team's standards once: the scoring rubric, the usage thresholds, and the library of save plays. A few minutes of conversation does it, with a request like "Make what we've done in this task so far into a skill, or edit the /pipeline-review skill with my feedback." The result is a customized skill that can be shared with teammates.